The technical lead at a fitness coaching company began by asking Claude about camera checks, and then his questions drifted toward putting live classes inside the app and handling events on the server. The probe-sdk skill in the partner-built Zoom plugin, from Anthropic's knowledge-work-plugins repository, has a routing guardrail for such cases, because the Zoom Probe SDK handles client-side diagnostics and not meeting or session join.

The guardrail gives Claude three instructions. If the user needs embedded meeting flows, Claude routes to the meeting-sdk skill. If the user needs custom real-time session UX, Claude routes to the video-sdk skill. If the user needs backend orchestration of events or APIs, Claude chains with the rivet-sdk, oauth and rest-api skills. For this lead, an embedded Zoom meeting points to meeting-sdk, a custom class experience points to video-sdk, and the server work calls for the three chained skills.